Auto mode in Claude Desktop on 3P with Amazon Bedrock relies on a safety check. The check reviews the actions Claude takes and blocks the ones it judges risky. Sessions ask the model provider to perform this review. Every request that asks for the review also describes the session to the provider, and that description includes details such as folder paths and a user name.